Can a message sent to a session be traced under a PHP service's own OpenTelemetry span, even though sessions are a beta part of the Anthropic PHP SDK? It can. The service activates its span, here `summarize_issues`, and sends the event while that span is active. The event has type `user.message` and a `text` content block, and the method that sends it is `$client->beta->sessions->events->send()`.

```php
// $tracer comes from OpenTelemetry\API\Globals::tracerProvider()->getTracer('my-service')
$span = $tracer->spanBuilder('summarize_issues')->startSpan();
$scope = $span->activate();

try {
    $client->beta->sessions->events->send($session->id, events: [[
        'type' => 'user.message',
        'content' => [['type' => 'text', 'text' => 'Summarize the open issues']],
    ]]);
} finally {
    $scope->detach();
    $span->end();
}
```